**Our bot files a "fix this setting" ticket for each `failed` control from the Compliance API Security posture endpoint. Some tickets have no current value to fix. What are we missing?**

A `failed` status has two possible causes. Either the current value does not meet the recommended value, or an attestation that the response leaves out gives this result, in which case `attestation` is `null`.

Your empty tickets are manual controls. No field names the kind of control, but for `failed`, a `null` `current_value` marks a manual one. In Python:

```python
if control["status"] == "failed":
    is_manual = control["current_value"] is None
```

Automatic controls need care too. One whose check passes is still `failed` when a Failed attestation is in effect, so the setting may already meet the recommendation.